SQL that references made-up tables or metric names is useless to an analyst. Claude Cowork avoids this by reading the model from files you provide, for example `finance-schema.sql`, `metrics-library.md` and `data-dictionary.xlsx` (dbt models can stand in for the schema export). Gather them in a single location and direct Cowork there; this is the working folder. The query, result table and answer memo that Cowork produces are saved into it too.